A veterinary clinic's developer wants pet owners to choose one appointment from several by clicking, and must decide what her tool should return. The picker template in the `build-mcp-app` skill (`mcp-server-dev` plugin, anthropics/claude-plugins-official) is a single-select list, and it expects this result:

```
{ content: [{ type: "text", text: JSON.stringify({ items: [{ id, label, sub? }] }) }] }
```

Each item has an `id`, a `label` and an optional `sub`. The widget parses the text, clears its list and draws every item as a clickable entry, with the label on top and `sub` in smaller grey text beneath, or empty when absent. A click sends a user message naming the item's `id`, not its label:

```js
app.sendMessage({
  role: "user",
  content: [{ type: "text", text: `Selected: ${it.id}` }],
});
```

So an appointment with the id `slot-3` produces the message "Selected: slot-3".